**Rust + Claude tool use: is the call-tool, send-result cycle automated, or is that on me?**

It's on you. Anthropic's Rust SDK doesn't have a tool runner, so a Rust program handles tool use by writing the manual loop.

The tool runner is a beta SDK helper that runs tools when Claude calls them, handles the request/response cycle, manages conversation state, and provides type safety and validation. It ships in the Python, TypeScript, C#, Go, Java, PHP and Ruby SDKs. In Rust, your own code handles the tool calls, the tool results and the conversation. The manual loop is also the recommended route in the other languages when you need human-in-the-loop approval, custom logging or conditional execution.